**Legacy ZDR workspaces and EFS buckets**

Legacy Zero Data Retention (ZDR) affects how a workspace adopts customer-owned storage under Enterprise Frontier Safeguards (EFS, in beta). Attaching your bucket through the Admin API to a workspace on Legacy ZDR moves the workspace to EFS. If that request fails and its `message` says the workspace can't move to your own storage, create a workspace with the bucket already attached. In the Claude Console on Claude Platform on AWS, an organization with Legacy ZDR uses a new workspace, selecting the **Enterprise Frontier Safeguards** card and the bucket during creation.